Mei builds tools for a biology lab whose computing runs in a Google Cloud project. She has a long list of paper abstracts to send to Claude together and needs to know where to post them.

The Message Batches API handles many Messages API requests as one job. On Google Cloud (Anthropic managed), a batch is created with a POST request to this URL:

```
https://claude.googleapis.com/v1/projects/$ANTHROPIC_GOOGLE_CLOUD_PROJECT/locations/global/workspaces/$ANTHROPIC_GOOGLE_CLOUD_WORKSPACE_ID/invoke/v1/messages/batches
```

Three pieces of context live in the path. `$ANTHROPIC_GOOGLE_CLOUD_PROJECT` follows `projects/`, the location is `global`, and `$ANTHROPIC_GOOGLE_CLOUD_WORKSPACE_ID` follows `workspaces/`. After `invoke` comes the same `/v1/messages/batches` path that the Claude API uses. Mei sets the two environment variables, and because the workspace is in the URL, the Google Cloud example sends no `anthropic-workspace-id` header.